**Multimodal support as a selection criterion for moderation**

Multimodal support means handling more than one media type, and needing it is an indicator for choosing Claude over a traditional ML or rules-based approach to content moderation. Claude's multimodal capabilities let it analyze and interpret content across both text and images. This makes it a versatile tool in environments where different media types have to be evaluated together.